Copying a colleague's setup into a marina berth-booking service, a developer hits a wall: the colleague runs Java 21, and the marina's server is on Java 17. The service's async Claude callbacks block while they query a bookings table, so it still needs its own pool for them.

In the latest version of the Anthropic Java SDK, the `completionExecutor` builder method takes the executor that runs those callbacks, and the right argument depends on the Java version. `Executors.newVirtualThreadPerTaskExecutor()` uses virtual threads, which require Java 21 or later. Before that, use a cached thread pool:

```java
AnthropicClientAsync client = AnthropicOkHttpClientAsync.builder()
    .fromEnv()
    .completionExecutor(Executors.newCachedThreadPool())
    .build();
```

If the marina upgrades to Java 21, only that argument changes. In either case, an `ExecutorService` passed here is shut down when the client closes, so it should be reserved for this client.